**Less room than there used to be**

Sunita installed eight add-on bundles in Claude Code during a curious weekend. Now, while editing a plain shell script that needs none of them, she wonders why her usage seems higher than before.

Enabled Claude Code plugins explain it. A plugin, once enabled, belongs to every session, including those in which she never touches it. For each skill, agent and command that Claude can invoke on its own, the name and description sit in Claude's context on every turn, so that Claude knows the item exists. Those tokens count toward her usage and reduce the space left in the context window, even when nothing from the plugin runs. Sunita can disable the plugins she doesn't need through `/plugin`, or from her shell with `claude plugin disable`.